Niamh, a university librarian, is cataloguing professional development resources for staff. For each entry she records who holds the copyright, which license applies, and who supported the work. A lecturer has asked her to add Anthropic's training for educators on teaching students to work with AI.

That training is Teaching AI Fluency, a Claude Academy course, and its acknowledgments give Niamh every field she needs. The course is copyright 2025 Rick Dakan, Joseph Feller, and Anthropic. It is released under the CC BY-NC-SA 4.0 license. The work was supported in part by the Higher Education Authority (Ireland) through the National Forum for the Enhancement of Teaching and Learning. Niamh should list all three copyright holders, enter the license as CC BY-NC-SA 4.0, and keep the words "in part" when she records the support.